A moving company's quote form describes the old home and the new home with the same fields. That shape is published at a URL on the company's server, and the developer pointed the schema at it. The Claude API returned a 400 error.

External references like `'$ref': 'http://...'` are unsupported in structured outputs, the feature that fits Claude's reply to a JSON schema. Local reuse works, since `$ref`, `$defs` and `definitions` are all supported. The shape moves into the schema itself:

```json
{
  "type": "object",
  "properties": {
    "from": { "$ref": "#/$defs/home" },
    "to": { "$ref": "#/$defs/home" }
  },
  "required": ["from", "to"],
  "additionalProperties": false,
  "$defs": {
    "home": {
      "type": "object",
      "properties": { "floor": { "type": "integer" } },
      "required": ["floor"],
      "additionalProperties": false
    }
  }
}
```

One more use returns a 400 error: a recursive schema built with `$defs` or `definitions`. Claude 5.5 and earlier models have some different rules and limits.